**Building up to agentic work with Claude Code**

Letting Claude Code run more agentically is something users become better at over time. An organization can support that progress by encouraging newcomers to ask questions about the codebase or to take on a small fix or feature first. During those tasks the user requests a plan, reviews what Claude suggests, and responds with feedback if the direction is wrong. This onboarding practice is known as starting with guided usage.